**Q: Since only admins manage Claude Tag Bundles, I figured it's harmless to attach a sensitive one to the whole Slack workspace. Am I missing something?**

Yes. A Bundle is a named set of access, such as credentials and repositories, and the members of a channel can use that channel's Bundles by going through Claude. A workspace attachment extends to the workspace's channels, public ones included, so members of those public channels could use it as well. Keep sensitive Bundles on private channels only. In the Claude Tag API, which is in beta for Claude Enterprise organizations only, that means creating a `slack_channel` target for a private channel and avoiding a `slack_workspace` target.